A developer building a code-repair bot trims each of Claude's responses down to the tool calls before adding them to the conversation history, on the theory that the status notes were only for the screen. That trimming drops blocks that belong in the history.

The notes are progress updates, a Messages API beta on models such as Claude Opus 5.5: short messages that Claude writes between tool calls, each returned as a thinking block. They go back to the API like any other thinking block, so the entire response belongs in `messages` on the next request. In the Python SDK:

```python
response = client.beta.messages.create(
    model="claude-opus-5-5",
    max_tokens=16000,
    thinking={"type": "adaptive", "display": "updates"},
    betas=["thinking-display-updates-2026-08-18"],
    tools=tools,
    messages=messages,
)
messages.append({"role": "assistant", "content": response.content})
```

The user message that carries the `tool_result` comes after that assistant message.